**`CLAUDE_CODE_GATEWAY_HINT_HEADERS` on older Claude Code versions**

`CLAUDE_CODE_GATEWAY_HINT_HEADERS` is an environment variable that administrators add to Claude apps gateway policies before enabling `require_loaded_settings`, the setting that rejects most programs other than Claude Code:

```yaml
env:
  CLAUDE_CODE_GATEWAY_HINT_HEADERS: "1"
```

Developers running Claude Code earlier than v2.1.340 are prompted to approve the variable when a policy adds it. If they decline, Claude Code exits. The rollout sequence has developers update to v2.1.340 or later before the variable is added.